**Q: What order does the corporate-legal plugin's setup interview go in, and should I have any documents ready?**

The cold-start-interview skill in Anthropic's claude-for-legal repository runs Part 0 first, which covers your role and your integrations, and then moves on to the modules. Modules are the practice areas that apply to you, chosen from M&A, Board & Secretary, Public Company, and Entity Management. The skill's step list names two seed documents, so these are the ones to have at hand: a diligence request list and one prior issues memo. After the seed documents comes an extraction step, in which Claude is told to extract categories, thresholds, memo format and AI tool config.